**Active** is the Claude Console status for a customer-owned bucket that at least one workspace is set to use under Enterprise Frontier Safeguards (EFS, beta). It can show before any objects arrive, so it doesn't prove that storage works. Check the `slab/` folder in the bucket instead. Objects there show that Sealed Safety Data arrives, though they don't show that Transcripts or Safety Cases arrive.